A Windows support technician works with files on a remote machine from Claude Desktop. His administrator had allowed every kind of download, yet a PowerShell script wouldn't come through, so he pasted its contents into Notepad and saved it by hand.

The managed setting in play is `remoteFileDownloads`. Claude Desktop v19.28495.1 (2026-12-15, also covering 19.28495.0) changed its value `all` so that it also covers script files such as `.js`, `.ps1`, and `.bat`. In that release the setting also left beta, with its default unchanged.

With `remoteFileDownloads` at `all` and the app on that release or later, his `.ps1` file is covered. Administrators who chose `all` earlier should know that the same value now includes scripts.